**Size limits for `match` in Claude Tag domain entries**

`match` is the object in a Claude Tag domain entry that selects which requests a Bundle allows or blocks. Two limits apply to it in the Claude Tag API (beta, Claude Enterprise organizations only):

| Field | Limit |
| --- | --- |
| Each list in `match` | 1–100 items |
| Each path pattern | 1–1,024 bytes |

A request outside either limit returns `400` with no error code.